**Q: To take someone out of a Zoom Phone call pickup group, I put their extension ID right in the URL of a DELETE request, correct?**

Correct. The Zoom Phone API removes members from a call pickup group with the operation `removeGCPMembers`, whose path carries both the group ID and the extension ID:

```
DELETE /phone/group_call_pickup/{groupId}/members/{extensionId}
```

The other two membership operations use the shorter path `/phone/group_call_pickup/{groupId}/members`, with no extension ID in it. GET on that path lists the group's members (`listGCPMembers`) and POST adds members (`addGCPMembers`). All three appear under Group Call Pickup in the Phone reference of the partner-built Zoom plugin for Claude in anthropics/knowledge-work-plugins.